`--permission-prompts none` matters most in Claude Code runs that have a permission host. A permission host is either an Agent SDK app with a `canUseTool` callback or an MCP (Model Context Protocol) tool that you pass with `--permission-prompt-tool`. If you supply neither the flag nor the `permissions.denyInsteadOfPrompting` setting, the run waits for that host to answer each permission request.